Copying a Zoom Video SDK React Native project can break a dependency that is declared as a relative local link (`../`), because the link does not resolve in the copied layout. The visible result is a red screen in the startup bundle or in `src/App.tsx`, where the Metro bundler says that it cannot resolve `@zoom/react-native-videosdk`. This diagnosis is given by the "Common Issues" guide in the Zoom plugin for Claude, part of the anthropics/knowledge-work-plugins repository.